**OpenTelemetry export for the Claude API: an overview**

On October 14, 2026, Anthropic announced OpenTelemetry export in beta. The feature sends spans for Messages API requests and for Claude Managed Agents sessions to a customer's own tools. A span is a record of one unit of work, such as a request, and a trace is a set of related spans.

The feature is meant for API accounts. Its purpose is to let a team follow its Messages API requests and Claude Managed Agents sessions in the observability platform it already uses, where that activity appears next to the rest of the team's systems. An observability platform is the tool in which engineers collect and inspect records of what their software is doing.

The export is not tied to a single receiving product. It sends traces to any platform that accepts OTLP, the OpenTelemetry protocol. For a team weighing the beta, the compatibility question is therefore whether its platform accepts OTLP.

Spans in the export have two origins. One is the Claude SDK, and the other is the API itself. A team that turns to OpenTelemetry export will be working with spans from one of these places or from both, and the feature was in beta as of its October 14, 2026 announcement.